**Five marks of an effective agent prompt**

A good agent system prompt says clearly what to do and how, is organized under clear headings, covers both normal and edge cases, supplies concrete steps and defines standards that can be measured. Those qualities are labeled specific, structured, complete, actionable and testable in the closing summary of `system-prompt-design.md`, part of the plugin-dev plugin in anthropics/claude-plugins-official. According to that guide, its patterns serve as templates, to be adapted to the author's domain and revised according to agent performance.